The Claude Code Champion kit, a playbook for engineers advocating Claude Code internally, is hosted on claude.dev at https://claude.dev/champion-kit/. The Claude Code documentation has a page for it at https://code.claude.com/docs/en/champion-kit, which describes the kit in one sentence and links readers to the claude.dev address, where the playbook itself is read.